**Can a custom role ever turn Security Center off and on?**

*I've run our claude.ai organization for a while, and my understanding is that custom roles stop short of disabling the Security posture page. Is there an exception?*

There is one: a custom role with **Owner access**, which is a row on the role's **Admin permissions** tab. A member whose role type is **Custom** and who holds such a role has the same abilities on the Security posture page as an **Owner** or **Primary owner**. All three can see the page, attest, clear attestations, and turn the page off and on.

These three are also the only routes to the page if your custom roles have no **Security posture** row. Where that row exists, its **Can view** and **Can manage** settings never include turning the page off or on.